A Claude Desktop SSH session can keep working on a host with no available sandbox and then show "A required sandbox isn't available" when the user resumes it, opens a side chat, or a scheduled run begins. Each of those events starts Claude Code on the host, and the sandbox check happens at every start, with Claude Code exiting when it fails. This is the effect of `sshHostSandboxUnavailable` set to `refuse`, which leaves running sessions alone until they next start.